A data engineer at a nonprofit keeps a reporting copy of donor contacts and wants to know which Salesforce records changed or disappeared since last week, without pulling the whole table. Two Salesforce REST API endpoints, described in the salesforce-api skill of Anthropic's claude-tag-plugins repository, answer this:

```
GET /sobjects/{type}/updated
GET /sobjects/{type}/deleted
```

The first returns the IDs of records updated in a time window, and the second returns the IDs deleted in one. Both take the same parameters, `start` and `end`, which must be in ISO-8601 format. There are two limits on the window: `start` and `end` can be at most 30 days apart, and the window can be at most 30 days old. A weekly job fits within those bounds. If his job stopped for two months, these endpoints could not cover the older part of the gap.